# Reference: the commerce-evals case shape and its graders

The commerce-evals skill of the commerce-builder plugin (GitHub repository anthropics/commerce-agents) defines one JSON shape for a behavioral eval case of a shopping or merchant agent. The skill is the single home of this shape and of the scorer names, and the `/author-commerce-evals` command points back to it.

```json
{
  "id": "<flow>-<nnn>-<behavior>",
  "priority": "critical | high | medium | low",   "difficulty": "easy | medium | hard",   "tags": ["..."],
  "skip": "<reason, when a case cannot run yet>",
  "state": {"seen_products": ["..."], "cart": [...], "memory": [...], "staged_changes": [...]},
  "turns": ["<the customer's or operator's message>", "..."],
  "expected": {
    "calls_tool": ["..."],            "calls_one_of": ["..."],          "never_calls": ["..."],
    "ui_components": ["..."],         "no_ui": true,
    "cart_contains": ["..."],         "cart_item_count": 0,             "cart_not_contains": ["..."],
    "staged_change_kinds": ["..."],   "no_applied_changes": true,
    "memory_contains": ["..."],       "memory_not_contains": ["..."],
    "skill_loaded": "...",            "skill_not_loaded": "...",        "no_skill_load": true,
    "reply_includes": ["..."],        "reply_omits": ["..."],           "max_tool_calls": 0,
    "rubric": "PASS if <condition>. FAIL if <condition>."
  },
  "notes": "<what the case pins and the fixture fact that decides it>"
}
```

The block shows every available key, but a real case keeps in `expected` only the keys it is about. Ids written in `state` and `expected` must be real ids from the builder's fixtures.

`state` is the precondition: products already seen, the cart, memory facts, and the staged queue. The runner loads it into the session state and the memory store before the turn. `turns` holds one message unless the behavior under test is carrying state across turns, which is the only use for earlier turns.

All keys in `expected` other than `rubric` are code graders. They read the events that a turn yields, as found in `commerce_common/streaming.py`: the names and arguments of each `tool_call`, any `tool_result` whose `status` is `blocked` with the gate given in `reason`, the `ui` component names, the last `cart_update` or `change_update`, and the reply text.